**Briefing: The Loopio plugin for Claude**

Loopio is described in its Claude Marketplace listing as an AI-powered RFP and proposal response platform. An RFP, or request for proposal, is a document in which a buyer asks vendors to answer a set of questions as part of a bid. The Loopio plugin connects Claude to Loopio so that users can securely access and manage their content Library and can coordinate and respond to Projects with Claude. Using it requires an active Loopio subscription.

**Finding approved answers.** Under the heading "Effortless Evaluations," the listing says the plugin lets a team find approved answers in Claude, drawing on content that the team already trusts.

**Answering whole documents.** Under "Faster Responses," Loopio's listing claims that users can respond faster to entire RFPs, security questionnaires and DDQs (due diligence questionnaires) by answering with approved content. It adds that users can track progress and review results, and that they have visibility into the content sources from which answers are drawn.

**Positioning.** The listing presents the plugin as a way to make Loopio a native part of a team's AI tech stack, "providing a governed backbone for your sales and response workflows." Its one-line summary names three activities: searching approved response content, answering entire RFPs and managing projects.